A volunteer maintainer of a public bird-survey app adds a label to a pull request, expecting Claude to run its data-format check. Nothing starts. She has write access to the repository, so she assumes the setup is faulty. The pull request, though, was written by a student who doesn't have write access.

For a Claude Code cloud scheduled task with a GitHub trigger, a public repository adds a condition: the pull request's author and whoever caused the event, for example by adding a label, must both have write access to the repository. Her own access covers only the second half, so no session starts. The task's **History** list doesn't show events skipped for this reason, which is why she sees no failed entry either. Pull requests from forks are also skipped. Cloud scheduled tasks, formerly routines, are in research preview on Pro, Max, Ultra, Team, and Enterprise plans.